**I've spent years putting together lists of who might buy a company. Does the Claude plugin for bankers help with that, and does it stick to financial buyers only?**

The Investment Banking plugin for Claude has a use called Buyer List for this task, and it is not limited to financial buyers. Buyer List builds a universe, meaning a set, of both strategic and financial buyers for a company. The example prompt on the plugin's Claude marketplace listing is "Build a universe of strategic and financial buyers for a B2B SaaS company", which names both buyer types and describes the company by its kind of business. Buyer List is one of four example uses the listing names; the other three are CIM Builder, Strip Profile and Merger Model.